`message_stop` is the single event that closes a raw HTTP stream from the Claude Messages API, just as a single `message_start` opens it. One or more `message_delta` events come before `message_stop`. Earlier still are the content blocks, of which there can be several. Each block starts with `content_block_start`, continues with potentially multiple `content_block_delta` events and finishes with `content_block_stop`. `ping` events might also be dispersed through the response.